**Can I bump my `anthropic_federation_rule` from `workspace:developer` to `org:admin` with a one-line edit?**

No. A Workload Identity Federation rule lets a workload such as a CI job trade its identity token for a short-lived Claude API access token, and `oauth_scope` limits what that token can do. Through the Claude API, a rule's scope can only be `workspace:developer` or `workspace:inference`, so those are the two values available to Anthropic's Terraform provider:

```hcl
oauth_scope = "workspace:developer"
```

Any rule with a different scope, `org:admin` included, is created and managed in the Claude Console. For an `org:admin` rule, also check the service account it targets: its `organization_role` must be `admin`, since the default role, `developer`, isn't enough.